**Specification: a run viewer for Claude API code execution (Python back end)**

*Purpose.* The viewer displays responses from requests that use Claude's server-side code execution tool and lets a user save the files that were produced.

*Requirement 1: recognize five block types.* Responses interleave text with tool results. The viewer must handle `text`, `server_tool_use`, `bash_code_execution_tool_result`, `text_editor_code_execution_tool_result` and `code_execution_tool_result`.

*Requirement 2: show a status badge.* For a `bash_code_execution_tool_result` block, which carries code execution output, the pass or fail badge is derived from `return_code`.

*Requirement 3: treat the fifth type as normal.* `code_execution_tool_result` also carries code execution output. It can appear when some other tool in the request includes code execution in its `allowed_callers`. `web_search_20260209` and later versions do so by default, so a request with one of those web search versions may produce it.

*Requirement 4: do not assume `stdout`.* Inside a `code_execution_tool_result` block there may be an `encrypted_code_execution_result`. That object has `encrypted_stdout` instead of `stdout`, so the output pane must check which field is present.

*Requirement 5: save files safely.* Every downloaded filename is reduced with `os.path.basename()` before anything is written, which prevents path traversal attacks, where a name containing directory parts points outside the intended folder. Saved files go to a dedicated output directory.

```python
import os

OUTPUT_DIR = "viewer_downloads"

def save_download(filename, data):
    os.makedirs(OUTPUT_DIR, exist_ok=True)
    safe_name = os.path.basename(filename)
    with open(os.path.join(OUTPUT_DIR, safe_name), "wb") as f:
        f.write(data)
```